**If Claude Cowork is clicking around my browser in Auto mode, does anything see my screen, and is it stored?**

Yes, a screenshot can be seen and kept. Auto mode ("Automatically approve") lets Claude work without asking about each step and uses an automated check to review its actions before they run. When Claude uses a browser or your computer in this mode, that automated check can see the latest screenshot. Anthropic can also keep a copy of that screenshot in its record of the check. You can change modes at any time from the mode selector in the Cowork chat box.